**Questions admins ask about plugin sources in Claude Team and Enterprise organizations**

**What can members add without an admin?**
From **Add** at `claude.ai/customize/plugins/yours`, a member can add a marketplace by URL, upload a file, or choose **Create a plugin** or **Create with Claude**. Whether those options appear depends on the same organization setting that allows members to create skills.

**We set a marketplace allowlist. Why can members still upload plugins and see Anthropic's?**
In claude.ai, the allowlist and blocklist aren't checked against uploaded plugins or Anthropic-built marketplaces. To take an Anthropic catalog out, use **Remove from organization** on its row in **Organization settings > Marketplaces**. To stop uploads, turn off **User-created skills**, or **Members can create plugins** in the layout where **Policy** is its own page. Doing so also takes the other plugin options out of members' **Add** menu.

**We removed Anthropic's directory and want it again. How?**
If **Marketplaces** is a tab of **Plugins & skills**, select **Add**, then **Add marketplace**, then **Browse Anthropic sources**, and finally **Add** beside the one you want. If **Marketplaces** is a separate page, begin at **Add marketplace** and continue the same way.

**I put `blockedMarketplaces` in a settings file on my computer. Why does claude.ai ignore it?**
A settings file on a computer affects only Claude Code on that machine. The same is true of `strictKnownMarketplaces`, the allowlist key. For the lists to apply in claude.ai, an Owner adds them under **Managed settings** at **Organization settings > Claude Code**.